**Claude Tag scopes and who can edit each**

A Claude Tag scope is one level at which settings exist: the channel, its workspace, or the organization's Slack defaults, listed from nearest to broadest. The Claude Tag API (Claude Enterprise only, beta) updates the first two. Slack defaults are outside its reach; an organization owner changes them in claude.ai, mostly on the **Slack** page at https://claude.ai/admin-settings/claude-tag/channels/slack. A code channel, or a channel shared across an Enterprise Grid, can have one more level.